**Which client scopes do I strip from the deployment's Keycloak client?**

*I removed everything I could see on the Client scopes tab for our self-hosted Claude Managed Agents client, apart from `basic`. Am I done?*

Probably not, if you only looked at the first page. The Keycloak client that represents a self-hosted Claude Managed Agents deployment, in a realm that accepts the deployment's workload authorization grants, should keep `basic` and lose all the other existing client scopes. The list's second page holds two more to remove, `roles` and `web-origins`.

One more change belongs on that tab: open the client's dedicated scope and turn off **Full scope allowed**. The client scopes that you later create for the MCP server's own scopes are then added to this client as optional.